**DPIA MANDATORY in use-case-triage**

DPIA MANDATORY is one of four classifications that the `use-case-triage` skill, part of the `privacy-legal` plugin in Anthropic's anthropics/claude-for-legal repository, can assign to a processing activity. It means that a regime-mandated data protection impact assessment (DPIA) is required. The skill describes this as a harder bar, with involvement of the DPO (data protection officer) or GC (general counsel) likely. For this classification, Claude is told to research the applicable regime's trigger and cite primary sources.